**Q: Motley AI's "governed semantic layer": what's in it?**

It has three parts: shared metric definitions, dimensions and table relationships. The Motley AI plugin, listed in the Claude marketplace, gives Claude this governed semantic layer over a business database that the organization has connected. A metric definition sets out how a measure such as revenue or active customers is calculated, and table relationships record how the database's tables relate to one another. According to Motley's listing, Claude answers questions with those definitions, and editing the semantic definitions requires the editor role.